**`model` support for `browser_toolset_20260801`**

The `model` in a request has to support `browser_toolset_20260801`, the browser use tool. Otherwise the Claude API returns `invalid_request_error` before Claude runs. The supported models are `claude-fable-5-2`, `claude-mythos-5-2`, `claude-fable-5-1`, `claude-mythos-5-1`, `claude-fable-5`, `claude-mythos-5`, `claude-opus-5-6`, `claude-opus-5-5`, `claude-opus-5`, `claude-sonnet-5-6`, `claude-sonnet-5-5`, `claude-sonnet-5`, `claude-haiku-5-5`, and `claude-opus-4-8`. Pick one of these when the request declares the toolset in `tools`.